**Is "Viewer equals every read" a safe rule of thumb?**

*I teach new teammates that Claude Viewer reads anything and writes nothing. Any exceptions on Claude Models on Google Cloud (Anthropic managed)?*

There are eight exceptions on the read side. `roles/claude.viewer` holds every `get` and `list` permission on workspace resources, but these read permissions are outside it:

- Encryption keys: `externalKeys.get`, `externalKeys.list`
- Safety Cases: `complianceReviewCases.get`, `complianceReviewCases.list`, `complianceReviewNotices.list`, `complianceReviewItems.get`
- Usage and cost reports: `usageAnalytics.list`, `costAnalytics.list`

Among the three predefined Google Cloud IAM roles, only `roles/claude.admin` includes them, so moving someone up to `roles/claude.user` doesn't help. A Viewer who calls a route that needs one of them gets an HTTP 403 error. A more accurate rule is that Viewer reads workspace resources.